Claude Tag takes direction from replies in an alert's thread. After Claude posts its investigation of a paging alert in the on-call channel, anyone on the team can reply in that thread to answer Claude, correct it or steer it. Replying is open to the whole team, not just the on-call engineer. A rollback is different: Claude runs it only after the on-call engineer approves it in the thread.